Sending a first message to Claude from Rust takes three steps inside an async `main` marked `#[tokio::main]`: make a client, describe the request, and await the reply. In the beta Anthropic Rust SDK, those steps map to `Client::from_env()?`, the `MessageCreateParams` builder, and `client.messages().create(params).await?`. The function returns `anthropic::Result<()>`.

```rust
use anthropic::Client;
use anthropic::types::messages::{MessageCreateParams, MessageParam, Model};

#[tokio::main]
async fn main() -> anthropic::Result<()> {
    let client = Client::from_env()?;
    let params = MessageCreateParams::builder()
        .model(Model::ClaudeOpus5_6)
        .max_tokens(1024)
        .messages([MessageParam::user("Hello, Claude")])
        .build();
    let reply = client.messages().create(params).await?;
    println!("{}", reply.text());
    Ok(())
}
```